Two requests land on a product manager's desk at a property management firm that uses Zoom Phone. Leasing agents want to place and take calls from inside the firm's web app. The operations director wants reports built from past calls.

The `build-zoom-phone-integration` skill, part of the partner-built Zoom plugin in Anthropic's knowledge-work-plugins repository, separates these with its routing guardrail, a short set of rules that match a need to an approach. When the user needs embedded softphone behavior in a web app, the skill says to use Smart Embed, which works through an iframe plus postMessage. When the user needs call records, analytics or automation, it says to use the Zoom Phone REST API and webhooks. The agents' request therefore goes to Smart Embed, and the director's reports go to the REST API and webhooks.